The condense_part prompt in Anthropic's Clinical Trial Forecast skill tells Claude to allocate words by load when it shortens a part of a forecast report. The prompt supplies a ranking of where the forecast's uncertainty sits, through this placeholder:

```
Where the forecast's uncertainty sits (allocate the words by load):
{{load_bearing}}
```

A step counts as load-bearing when its parameters are at the top of that ranking.